A platform engineer at an online retailer has inherited a long backlog of security findings from Rapid7 InsightVM, spread over systems that run in more than one cloud. She has to decide what to patch first, she wants to follow weaknesses across those clouds, and she would rather not request a fresh data pull each time a new question comes up.

The Rapid7 Bulk Export plugin names a capability for each concern. Its Claude marketplace listing says that it "Supports export reuse, EPSS-based prioritization, and cross-cloud vulnerability tracking." Export reuse means using an existing export again. EPSS-based prioritization ranks vulnerabilities using EPSS as the basis. Cross-cloud vulnerability tracking follows vulnerabilities across clouds.

These three capabilities are the listing's own claims. They sit on top of the plugin's basic design, which loads Rapid7 vulnerability and asset data into a local DuckDB database and offers SQL query tools over it.